One `multiagent` configuration of type `multiagent_20261001` in Claude Managed Agents can hold both a roster and dynamic workflows. The roster is the set of agents that the agent coordinates. Dynamic workflows let it run many agents in phases as a background workflow run. An agent that coordinates subagents and also has workflows enabled is configured in this shape, where `{...}` stands for the subagent details:

```
multiagent: {
  type: "multiagent_20261001",
  subagents: {...},
  workflows: {type: "enabled"}
}
```